REVIEW.md in Anthropic's anthropic-sdk-rust repository sets a casing rule for new hand-written public names, parameters and options, and a word in the wrong case is reported as "Important". In PascalCase and camelCase, an initialism (an abbreviation made of initial letters) must be written like a word, as in `ApiKey`, `AwsClient` and `UserId`. A product name that isn't an initialism must keep its capitals, as in `GitLab`. The rule does not apply when the name overrides or implements an existing one, or when it is the same option on another client.